Thinking on Claude Platform, the work Claude does before it answers, also applies to agents that use tools. With thinking, an agent built on Claude can reason between tool calls and keep its reasoning from one turn to the next. Responses carry that reasoning in thinking blocks, which the application must store and send back during a tool loop. In other turns, sending them back is recommended, because the models that keep earlier blocks use that reasoning.